**Q: My understanding is that to put the anthropics/commerce-agents shopping agent on our own store, we'd have to rewrite most of the `shopping_agent` package, including prompts and tool definitions. Is that right?**

No. A deployment supplies two things: it implements `StorefrontBackend`, which is defined in `backend.py`, and it constructs a `ShoppingAgentConfig`, which is defined in `config.py`. The rest of the `shopping_agent` package, located in `shopping-agent/core`, is consumed as is, and that includes the prompt builders and the tool contracts.

If your catalog has products with options and variants, read `docs/backends.md` in the same repository. It covers how to map such a catalog onto the package's `Product` type. Business rules, authorization and compliance remain the deployment's responsibility.